**One summary on the wrong model is enough to break older thinking**

Picture a thinking block from `claude-mythos-5-1` that has been carried past three compactions on the Claude API. The first and third ran on `claude-mythos-5-1`, but the second ran on a model without preserved thinking. That block no longer counts as valid, even though the latest summary came from a suitable model. Summarizing on the same model that holds the conversation would have avoided the gap. The rule at work is the model condition for kept thinking in beta compaction (`compact-2026-09-04`): every compaction since the block's creation must use a preserved-thinking model.